Claude.ai, the web interface for Claude, is the tool that Anthropic's guide "How to integrate APIs seamlessly" (October 27, 2025) recommends for understanding how an API handles authentication. The suggested method is to paste the API documentation into Claude.ai and ask specific questions about the authentication requirements. The guide says Claude then breaks down OAuth2 flows, token refresh cycles and header requirements in plain language.